**Bash tool: one round trip per call**

Each call to the Claude API bash tool (`bash_20250124`) is one round trip between Claude and the developer's application. With a supported model such as `claude-opus-5-6`, the steps are:

1. Claude returns a `tool_use` block containing the `command` to run.
2. The application runs the command in its bash session.
3. The application returns the output, stdout and stderr together, in a `tool_result` block.
4. Claude either requests another command in the same session or responds with text.